**Is it safe to run tunnel setup a second time?**

Repeating `docker compose run --rm setup` on a Claude Platform MCP tunnel host (research preview, programmatic access) does not produce a duplicate tunnel; the tunnel ID and CA already saved in `data/` get picked up again. Two situations differ: the folder is empty, or `TUNNEL_ID` now has another value. Either one triggers a fresh CA, and with two certificates already active, one must first be revoked in the Console. This behavior is the idempotency of `setup init`.